Priya runs operations for a small design studio and has linked a dozen outside services to Claude over the past year. She now wants some say over how all of them enter a chat, without disconnecting any.

The setting for this is **Tool access**. Claude calls those linked services connectors, and Tool access controls when and how they are loaded into a conversation. Managing that loading helps Claude work more accurately and efficiently, and the benefit matters most for people like Priya who have added 10 or more connectors.

She can reach it inside a chat by clicking the "+" button in the lower left corner, mousing over "Connectors," then "Tool access," and choosing Auto, Always available, or On demand. Her choice covers only that conversation.